**Q: My PDF is already uploaded to the Files API. Where does the ID go in the request? Do I just mention it in my prompt?**

The ID goes in a document block, which is a content block with `type` set to `"document"`. Inside that block's `source`, set `type` to `"file"` and `file_id` to the ID you received when you uploaded the PDF:

```python
{"type": "document", "source": {"type": "file", "file_id": file_id}}
```

Note the two `type` fields. The outer one says the block is a document, and the inner one says the document comes from a stored file. Put this block in the content of the user message of your Claude API request, next to a text block holding your question. The PDF still counts as input tokens in that request.